Under 30 minutes was the median time from request to mitigation, counting confirmed mitigations, and under 0.1% of acted-on alerts ended in a false-positive takedown, as of mid-November 2026. Both numbers describe a platform on which alert triage happens with no analyst involved. That platform is Doppel, which stops phishing and other social engineering attacks and is the subject of an Anthropic case study.